**Does Webex for Claude cover the task? A decision guide**

Webex for Claude is the Claude marketplace listing for the Webex Suite MCP. By the listing's account, it brings secure access to three kinds of content into Claude: Webex meetings, messages and Vidcast videos. A task can be checked against those areas.

**If the task concerns a meeting,** it is covered when it involves viewing upcoming or past meetings, creating or updating one, or checking who attended and their status. Getting a summary and accessing recordings and transcripts are also supported.

**If it concerns a conversation,** the messaging capabilities apply. A user can read or send messages, run a search across all their Webex spaces and messages, and create and manage spaces, all without opening Webex.

**If a file is involved,** sharing and downloading are part of messaging as well. The tool list has three file tools, named `webex-share-file`, `webex-download-file` and `webex-upload-file`.

**If the content is a video,** Vidcast is the relevant area. A user can browse the videos they own, find those that others have shared with them, or search org-wide Vidcasts. Transcripts and highlights are available from any video, which the listing presents as a way to get its key moments.

**If the task involves a webhook,** the tool list includes `webex-manage-webhook`.